When an iPhone managed by Tinyphone is lost or stolen, it can be made to ring, located, or locked with a message. Once found it can be unlocked, and erasing it is a further option, which the plugin's listing says Claude asks the user about first. These steps are the subject of `tinyphone-lost-phone`, one of the skills in the Tinyphone plugin in the Claude marketplace.